# Design note: in-app AWS sign-in for a Claude Desktop on 3P rollout without a proxy

**Context.** An organization is deploying Claude Desktop on 3P (Claude Desktop on third-party inference) with Amazon Bedrock. Its users have no AWS tooling, and it runs no proxy in front of Amazon Bedrock.

**Rejected option.** Identity provider sign-in depends on a proxy at `inferenceBedrockBaseUrl`. Sending identity-provider tokens straight to Amazon Bedrock fails, because its endpoints, including VPC endpoints, reject them. Without a proxy, in-app AWS sign-in is the approach to use.

**Chosen option.** In-app AWS sign-in uses the organization's own AWS IAM Identity Center instance. Nothing has to be prepared on each device. The administrator distributes the four `inferenceBedrockSso*` keys in the managed configuration. Client registration isn't an administrator task either: at runtime the app dynamically registers an OIDC client with Identity Center, so no client ID is created or handed out.

**Network requirements.** Sign-in and token refresh contact the IAM Identity Center endpoints for the region in `inferenceBedrockSsoRegion`. With that key set to `us-east-1`, the firewall allows:

- `oidc.us-east-1.amazonaws.com`
- `portal.sso.us-east-1.amazonaws.com`

The general forms are `oidc.<sso-region>.amazonaws.com` and `portal.sso.<sso-region>.amazonaws.com`. The region is Identity Center's, which may differ from the Amazon Bedrock region.

Once the SSO keys are set, both hosts show up automatically in the **Egress** section of the in-app configuration window, so an allowlist built from that output already covers them. The browser step reaches two more destinations: the AWS access portal at `*.awsapps.com` and, where Identity Center is federated, the external identity provider.